`CreateSession` authorizes `POST /v1/sessions` on Claude Platform on AWS and is one of six IAM actions for sessions. `ListSessions` authorizes `GET /v1/sessions`, `ArchiveSession` authorizes `POST /v1/sessions/{id}/archive`, and `DeleteSession` authorizes `DELETE /v1/sessions/{id}`. The other two each span several routes: `GetSession` handles reads of a session, and `UpdateSession` handles writes to an existing session, including its events, resources and threads.